**New here. What does "BM25" mean in Claude's tool search, and is it the only option?**

BM25 is one of two variants of the tool search tool, the Claude API feature that lets Claude look up tools on demand. With BM25, Claude phrases its searches as natural language queries. With the other variant, Regex, Claude constructs regex patterns and searches with those. You select a variant through the `type` of the entry in your `tools` list:

```json
{"type": "tool_search_tool_bm25_20251119", "name": "tool_search_tool_bm25"}
```

```json
{"type": "tool_search_tool_regex_20251119", "name": "tool_search_tool_regex"}
```

In both cases Claude writes the query, not your code. Claude 4.5 and later models support the two variants.